**`content_scan: null`**

`content_scan: null` on a Claude Enterprise plugin version means the version was never scanned, for instance because it was stored before scanning was turned on. It is not a failure. The scan does not withhold the plugin for such a version, and a Plugins API request to serve it is allowed. Content scanning itself is an organization setting in claude.ai, and it is not offered to organizations that use customer-managed encryption keys or zero data retention.